A missing or non-executable file, a badly formatted value, a Claude Code version that the app rejects, and a failed check on an SSH host can all end the same way in Claude Desktop on 3P: the Code session doesn't start. These problems group into three causes, namely the launcher file or value, the version that the launcher runs, and the checks on an SSH host. They are the documented things to check for a corporate launcher, an organization's program for starting Claude Code on macOS or Linux, though the list isn't exhaustive.